**Q: What OAuth scopes do the Zoom Calendar ACL endpoints take?**

Each takes an unsuffixed scope or its `:admin` variant. The Zoom plugin in Anthropic's `knowledge-work-plugins` repository lists five endpoints under the `acl` group of Zoom Calendar in its granular scopes reference:

| Endpoint | Scopes |
|---|---|
| Create a new ACL rule | `calendar:write:acl`, `calendar:write:acl:admin` |
| Get the specified ACL rule | `calendar:read:acl`, `calendar:read:acl:admin` |
| Update the specified ACL rule | `calendar:update:acl`, `calendar:update:acl:admin` |
| Delete an existing ACL rule | `calendar:delete:acl`, `calendar:delete:acl:admin` |
| List ACL rules of specified calendar | `calendar:read:list_acl`, `calendar:read:list_acl:admin` |

None of the five is listed with a `:master` scope. Listing a calendar's rules uses `list_acl`, while the other four operations use `acl`.